**Q: I came across the Chariot plugin for Claude. It's aimed at individual donors who want to track their own giving, right?**

No, its audience is on the receiving side of the gift. The Chariot plugin in the Claude marketplace is built for nonprofits and their finance teams. According to its listing, Chariot brings the organization's entire donation workflow into the conversation with Claude, and the listing names four parts of that workflow: records, deposits, reconciliation and reporting. A finance staffer at a nonprofit is the kind of user it describes.